**Claude Tag sessions that stop mid-task**

A Claude Tag session in Slack can start and then stop partway through a task, and Claude posts a message in the thread when it does. For most of these messages the work is still there, and the same thread picks up where it stopped. A disconnect is the exception: work that existed only on the machine running the session, the sandbox Claude works in, can be lost.